# Questions administrators ask about maintaining Claude for Government connectors

A connector links Claude to an MCP (Model Context Protocol) server. Tenant administrators and organization owners manage connectors on the **Connectors** card under **Settings > Config**.

**How do I change a connector, and can an edit erase anything?**
Edit it on the card. Picking a different authentication method wipes any stored secret and the app details that were saved for **OAuth (pre-registered app)**.

**The wizard asked me to sign in while it looked for the server's tools. Will members use my credential?**
No. That sign-in belongs to tool discovery, which uses the credential a single time in your browser and never stores it. Members authenticate according to the **Authentication** choice on the Server step.

**What does the remove button do?**
It deletes the connector next to it. Every product loses the connector when the change takes effect.

**I deleted a connector, yet members still have one with that name. Why?**
Your entry may have been taking priority over an inherited connector of the same name. Once yours is deleted, the inherited connector applies again.

**A member gets "Connection to server failed. You can try again." after clicking Connect in Claude Desktop. Where do I start?**
Confirm three things: the server's address is reachable from the device, the redirect URI appears in the app you registered, and the callback port isn't held by another program.

**How can I tell those three causes apart?**
A redirect URI that the sign-in provider doesn't list brings up the provider's own error page in the member's browser. For an unreachable address or an occupied callback port, the reason is written to the member's `main.log`.